**Memo to a new organization owner: the keys you can scope yourself**

You now hold the organization owner role in Claude Enterprise, so developers may ask you for an Enterprise Admin API key. A scope is a permission that such a key holds. Your role limits which ones you can pick: Compliance API scopes only, and only on a key for your own organization. The primary owner can select any scope, so send every other request to that person.

Four scopes are within your reach, and none of them works unless the Compliance API is on:

| Scope | Typical request |
|---|---|
| `read:compliance_activities` | Read the Activity Feed |
| `read:compliance_user_data` | Read members' content and user records |
| `delete:compliance_user_data` | Delete chats, files, projects, project documents, and code artifacts |
| `read:compliance_org_data` | Read how the organization is set up |

The two `_data` read scopes are easy to confuse. With `read:compliance_user_data`, a key gets chats, files, projects, artifacts, and session transcripts, along with organization users, group members, and user preferences (that last item is in beta).

With `read:compliance_org_data`, a key gets organization metadata (names, types, roles, and groups), effective settings, and security posture. It can also call every Plugins API `GET` endpoint and every Connectors API `GET` endpoint, the latter in beta. A developer who wants only to look at plugins or connectors can therefore be served by a scope that you are allowed to select.